**Keeping later GKE versions from refusing sandboxes**

Later GKE versions won't accept new sandboxes unless the cluster records `v1beta1` as the only stored Agent Sandbox version. For self-hosted Claude Managed Agents, that record is written a single time per cluster, after all objects have been stored as `v1beta1`:

```bash
kubectl patch crd sandboxes.agents.x-k8s.io --subresource=status \
  --type=merge -p '{"status":{"storedVersions":["v1beta1"]}}'
```

Apply the same patch to `sandboxclaims.extensions.agents.x-k8s.io`, `sandboxtemplates.extensions.agents.x-k8s.io`, and `sandboxwarmpools.extensions.agents.x-k8s.io`. These four `storedVersions` patches are step 5 of the move to `v1beta1`.